**Plan mode before a cross-package edit**

Plan mode in Claude Code is where to begin a change that touches several packages of a monorepo, such as revising a shared type and all of its call sites. In plan mode, Claude writes the plan to a file. The order is what matters for this technique: planning comes first and editing follows. Planning before editing is one of two ways to help keep a cross-package change consistent, alongside giving Claude the entire change in one session.